The error handler in a product-catalog enrichment pipeline was removed with a comment: the job already confirms each retailer is linked at startup, so billing can't fail. A reviewer questions that reasoning.

The reviewer is right. In Claude Platform OAuth linked billing (beta), `GET /v1/user_profiles/{id}` reports `connection_status.type`, and the value `connected` says that a connection between the retailer's Claude organization and the app is active. It makes no promise that a given request will bill that customer. Every request that bills a linked customer has to handle the `403` codes and the two `402` billing errors. The startup check can stay as an early filter, but the pipeline needs its per-request handling back so that each catalog item's call deals with those responses.